Opting out of error reporting in Claude Code takes one environment variable, `DISABLE_ERROR_REPORTING`, holding any value that isn't empty:

```bash
export DISABLE_ERROR_REPORTING=1
claude
```

Opting back in is where mistakes happen. Writing `DISABLE_ERROR_REPORTING=0` or `DISABLE_ERROR_REPORTING=false` does not restore reporting, since those values are non-empty and keep the opt-out active, unlike the behavior of most on/off variables. Unset the variable completely to have Claude Code report errors again.